The Anthropic Rust SDK (beta), a library for calling the Claude API, is added to a project as `anthropic` alongside the Tokio runtime. It needs Rust 1.94.1 or later. Two Cargo commands handle installation, and the second one enables Tokio's `macros` and `rt-multi-thread` features:

```bash
cargo add anthropic
cargo add tokio --features macros,rt-multi-thread
```